**Q: Writing error handling for Update Plugin. Which endpoint-specific codes exist, and where in the body are they?**

For `POST /v1/organizations/plugins/{plugin_id}` in the Claude Enterprise Plugins API, read `error.details.error_code` in the response body. It can hold six values:

| `error_code` | HTTP status |
|---|---|
| `cmek_key_disabled` | 400 |
| `cmek_key_network_blocked` | 400 |
| `scan_failed` | 400 |
| `sandbox_egress_restricted` | 403 |
| `scan_pending` | 409 |
| `skill_name_taken` | 409 |

Several codes share a status, so branch on the code: `scan_pending` can be retried once the content scan finishes, while `skill_name_taken` reports a skill name conflict. The general HTTP errors can also be returned, so keep a fallback for them.